**Q: I assume `credential_host_restricted` in the Claude API beta means the host is off limits to every credential, no matter whose. Is that right?**

No, that describes a different code, `credential_host_not_allowed`. In the Claude API beta reference, `credential_host_restricted` points to your own organization: it has a network rule that either blocks requests to a host in your request or requires approval for them. The host is therefore not necessarily blocked outright, since an approval requirement produces the same code.

Both errors arrive with HTTP status 400, so the code is what tells them apart. The details object for the network-rule case is `BetaCredentialHostRestrictedErrorDetails`, whose `error_code` field is `"credential_host_restricted"`.